# Troubleshooting: a method is missing on a Claude Tag bundle sub-resource (Rust SDK)

These entries apply to the beta Claude Tag bundle resources in the Anthropic Rust SDK, reached from `client.beta().organization().claude_tag().bundles()`.

## `targets()` has no `update`

**Cause.** Code written for `credentials()` or `domains()` was copied over. Those two accessors have `create`, `retrieve`, `update`, `list` and `delete`, whereas `targets()` has four of the five and omits `update`.

**Fix.** Limit the code to the methods that targets support:

- On `/v1/organizations/claude_tag/bundles/{bundle_id}/targets`, `create(TargetCreateParams)` is a `POST` returning `BetaClaudeTagBundleTarget`, and `list(TargetListParams)` is a `GET` returning `Page<BetaClaudeTagBundleTarget>`.
- On `/v1/organizations/claude_tag/bundles/{bundle_id}/targets/{target_id}`, `retrieve(TargetRetrieveParams)` is a `GET` returning `BetaClaudeTagBundleTarget`, and `delete(TargetDeleteParams)` is a `DELETE` returning `BetaClaudeTagDeletedBundleTarget`.

## `plugins()` has no `list`, `create` or `delete`

**Cause.** Plugins are not addressed one by one. The path is `/v1/organizations/claude_tag/bundles/{bundle_id}/plugins`, with no plugin ID in it.

**Fix.** Read with `retrieve(PluginRetrieveParams)` (`GET`) and change with `update(PluginUpdateParams)` (`POST`). Each returns `BetaClaudeTagBundlePlugins`.

```rust
// params: PluginRetrieveParams
client.beta().organization().claude_tag().bundles().plugins().retrieve(params).await
```

## `repositories()` has no `list`, `create` or `delete`

**Cause.** Repositories are arranged like plugins. The path `/v1/organizations/claude_tag/bundles/{bundle_id}/repositories` ends at the bundle's repositories and includes no repository ID.

**Fix.** The two available methods are `retrieve(RepositoryRetrieveParams)`, sent as `GET`, and `update(RepositoryUpdateParams)`, sent as `POST`. Expect `BetaClaudeTagBundleRepositories` from both.